Path C1 in the design step (step 7) of rfq-to-quote, a Claude for Manufacturing skill, works from a STEP file. When there is a STEP file with no drawing and CAD is unavailable, the skill reads the STEP as a text file under the label "C1: STEP read without CAD (unverified)", citing every value and marking each one unverified. If that is not possible, it uses a hand-entered feature list, and failing that it skips step 7, with a label.